A risk flag raised by a legal skill, or that skill's characterization of regulatory guidance or case law, should not be read as Anthropic's view of the law. The same holds for suggested frameworks and checklist items: their function is to support the analysis that the reviewing attorney performs. This disclaimer, that the plugins are no expression of Anthropic's legal positions, appears in the README of Claude for Legal on GitHub (anthropics/claude-for-legal).